**Ex-employee's plugins are still in use. How do I cut them off?**

As an Owner of a Claude Team or Enterprise organization, start from the notice that counts former members who still share items:

1. In **Organization settings**, go to the **Inventory** tab of **Plugins & skills**, or to the **Plugins** page, and select **Review** in the notice.
2. Select the person in the list of former members.
3. Select **Stop sharing** for one item, or stop sharing all of that person's items at once.
4. Confirm.

Everyone the item is shared with loses access right away, so people relying on it are affected as soon as you confirm. Until you do this, a former member's shared items keep working for their recipients.